**How long is data kept with the 5.2 models, and can an older zero-retention agreement override that?**

Claude Fable 5.2 and Claude Mythos 5.2 both require 30-day data retention, and Anthropic classes both as Covered Models. An older agreement doesn't override the requirement by itself. Under legacy zero data retention, known as Legacy ZDR, neither model is available unless Anthropic has expressly authorized it.

Choosing one model over the other makes no difference here, since the rule is identical for both. It applies to Claude Fable 5.2 even though that model is otherwise open to all customers on the Claude API.